**The `[x1, y1, x2, y2]` format in Claude prompts**

The `[x1, y1, x2, y2]` format describes a bounding box by its top-left corner followed by its bottom-right corner. Naming it in a prompt, together with an explicit request for pixel coordinates, is how Claude works best:

```text
Return the bounding box of each table as [x1, y1, x2, y2] (top-left and bottom-right corners) in pixel coordinates.
```

Claude does not work well when told to produce normalized values, such as numbers between 0 and 1000. An application that needs such a scale should compute it in its own code from the pixel results.